**An inventory for the internal wiki**

Marguerite, a technical writer at a software consultancy, maintains a wiki page for every integration that her colleagues use with Claude. Each page must name exactly what the integration exposes, and today she is documenting the one for Airwallex.

Airwallex Developer is a Model Context Protocol (MCP) server in the Claude marketplace, and its listing names 12 tools:

- `create_transfer`
- `list_transfers`
- `simulate_transfer_result`
- `list_beneficiaries`
- `get_fx_quote`
- `list_global_accounts`
- `get_balances`
- `simulate_create_deposit`
- `create_payment_link`
- `list_payment_links`
- `search_public_docs`
- `read_integration_best_practices`

She copies the names exactly and adds a short summary above them. The server helps developers integrate with Airwallex capabilities by bringing Airwallex documentation, API references and sandbox testing tools directly to Claude, and developers use their sandbox credentials to get started.